When an old domain needs to lead to a new site, its owner may want every path to be kept in the move. A user who asks Claude for this through WeInc's plugin gets exactly that, according to WeInc's listing, and can later redirect the domain somewhere else or disconnect it whenever they choose. The plugin's name in the Claude marketplace is Domain for Anything by WeInc.